**Does maintaining a Skill call for a different method than building it?**

Refine, test, watch, report back: a developer improving an existing Agent Skill keeps moving among these activities, just as during creation. Refinement happens in conversation with an expert Claude instance (Claude A). Testing happens on another instance that performs work with the Skill loaded (Claude B). What the developer notices in Claude B's behavior becomes the material for the next conversation with Claude A. This arrangement is the same hierarchical pattern that produced the Skill in the first place.